**Q: I'm new to Claude Code plugins. What do I type to install Claude for Healthcare?**

Run two commands inside Claude Code. The first adds the marketplace, and the second installs the plugin from it:

```
/plugin marketplace add anthropics/healthcare
/plugin install healthcare@healthcare
```

The name `healthcare@healthcare` follows the pattern plugin-name @ marketplace-name. If you received a tarball or a repo path instead, point the marketplace command at the absolute path of the folder that contains `.claude-plugin`:

```
/plugin marketplace add /absolute/path/to/folder-containing-.claude-plugin
```

Anthropic marks the plugin as experimental and provides it as-is for evaluation against test or sandbox systems.